A deployment of self-hosted Claude Managed Agents that uses the Files API can come out of a database restore with files whose contents no longer exist. Getting a list of those files is part of checking the restored deployment. The instructions for producing it are in the documentation that ships inside the new release's archive, and the command they describe is `cma-server files audit`. The step applies only if the restored deployment uses the Files API.